**How the server handles `system.message` content**

`system.message` content is appended, not substituted. When a Claude Managed Agents (beta) session receives the event, the server adds the content to the session's system context as a `role: "system"` turn. The top-level system prompt stays in place. That prompt is set by the `system` field on the agent definition, which is `System` in C# and Go and `system_` in Ruby. The event needs a model that supports mid-conversation system messages.